# How to Provision and Update the Agent in the Linear Managed Agents Quickstart

These steps apply to the Linear × Claude Managed Agents bridge in `managed-agents/linear` of the anthropics/claude-quickstarts repository. They use `ant apply`, the `ant` CLI command that turns local files into Managed Agents resources, and they need ant 2.0 or later.

1. **Authenticate.** Run `ant auth login` or export `ANTHROPIC_API_KEY`. A key stored only in `.env` will not work, because `ant apply` does not read that file.

2. **Preview if you want to.** Passing `--dry-run` shows the plan first.

3. **Apply from the quickstart directory.** Name the directories rather than passing `.`:

   ```bash
   ant apply --yes agents environments
   ```

   The `--yes` flag skips the confirmation prompt, which matters when no terminal is available to answer it, as when Claude runs the command. The agent comes from `agents/linear-assistant.md`, the environment comes from `environments/linear-assistant.yaml`, and both IDs land in `claude-lock.json` for `src/resources.ts` to read.

4. **Start the server** with `bun run dev`.

5. **Publish later edits.** Re-running the provisioning command sends file changes to the resources that already exist. After editing `agents/linear-assistant.md`, a bare command is enough, and it releases the change as a new agent version:

   ```bash
   ant apply --yes
   ```

6. **Stop on a refusal.** The message `refusing to apply` means that a resource was changed or archived in the Console. The quickstart's CLAUDE.md instructs Claude to show the user the reason before it reaches for `--force`.